**Q: I'm fairly new to this. If the reviewer comments or the pictures in a Word document matter, what does the docx skill in claude-agent-sdk-demos have Claude do?**

For those, Claude reads the document's raw XML. The skill says raw XML access is needed for five things: comments, complex formatting, document structure, embedded media and metadata. A .docx file is essentially a ZIP archive of XML files and other resources, so the first step is to unpack it into a directory with the skill's script:

```bash
python ooxml/scripts/unpack.py <office_file> <output_directory>
```

The first argument is the Word file and the second is the directory that receives its contents. Claude then reads the XML files found there. Converting to markdown with pandoc is the skill's route for cases where only the text is wanted.